The `choices[]` field has a fixed size in Anthropic's OpenAI SDK compatibility layer, which lets an official OpenAI SDK send requests to the Claude API. Its length is always 1, so the only entry is at index 0. The request side follows the same rule: `n` must be exactly 1, and any other value returns a 400 error. This Python example reads the single entry:

```python
import os

from openai import OpenAI

client = OpenAI(
    api_key=os.environ.get("ANTHROPIC_API_KEY"),
    base_url="https://api.anthropic.com/v1/",
)

response = client.chat.completions.create(
    model="claude-opus-5-6",
    messages=[{"role": "user", "content": "Name a prime number."}],
)

print(response.choices[0].message.content)
```